A data engineer named Tomasz is building a warehouse table of Claude token usage per model and workspace. He worries that the report will show only the biggest consumers, so he plans a separate call for each workspace.

That workaround is unnecessary with the Claude API's beta endpoint `GET /v1/organizations/analytics/usage`. It returns one row per combination of the requested `group_by[]` dimensions that has usage in the range, and one per time bucket as well when `time_bucket_width` is set. Every combination comes back across pages rather than as a capped top set. Rows are ranked by the `order_by` metric or ordered by time bucket.

```
GET /v1/organizations/analytics/usage?starting_at=2026-03-01T00:00:00Z&group_by[]=model&group_by[]=workspace_id&order_by=output_tokens
```

With neither `group_by[]` nor `time_bucket_width`, a single row aggregates the whole range. Calls need a `read:analytics` API key or an Admin API key; organizations with HIPAA readiness enabled get a 400.